**Q: I've got a couple of old Linux boxes and one that's built on musl. How do I tell whether Claude Desktop can run SSH remote sessions on them?**

Look at each machine's C library. In an SSH remote session, Claude Desktop runs a remote server and the Claude Code engine on the host, and a Linux host needs either glibc 2.17 or later, or musl. Your musl machine meets this requirement. For the older boxes, run this on each host:

```
ldd --version
```

A glibc version of 2.17 or higher passes, and anything lower doesn't. The C library is one requirement among several: a Linux host must also be x86_64 or arm64 and meet Claude Code's system requirements.